Path and method restrictions in Claude Tag are set after a credential is saved, and a service's first credential added on the **Claude's connectors** tab is on in every Slack workspace and channel from the moment of saving. To have the limits ready before any channel gets access, an Owner or Claude Tag Admin reorders the work: put the connector in a fresh bundle, restrict it through **Edit** on its **What's in it** row, and only then choose where the bundle applies.